**Google-Managed Data Controls endpoints (Claude API beta)**

Get Google-Managed Data Controls is a Claude API beta endpoint that returns a user profile's encryption keys and storage buckets for Claude on Google Cloud's Agent Platform, along with each region's status. A user profile is the record of a registered end customer. Update Google-Managed Data Controls turns a control on or off, or changes the key or bucket set for a region. Controls and regions omitted from the update stay as they are.

```
GET  /v1/user_profiles/{user_profile_id}/providers/google/data_controls
POST /v1/user_profiles/{user_profile_id}/providers/google/data_controls
```